Stage managers text in bursts, and a theater rehearsal scheduler on Claude Fable 5.2 stores each text as its own user message. After the app revises an old cast list, a request fails, and the developer's cleanup routine deletes only the later pieces of saved reasoning.

The failure is the Claude API's history-editing 400, which names a thinking block "bound to a different conversation" at `messages.N.content.M`. The ordinary stripping rule is to remove that named block together with every thinking block after it, then retry once.

This conversation falls under the exception. When a history contains two same-role messages in a row, or any `role: "system"` messages, every thinking block must be removed, including those before the named one. The routine should check for those two patterns first, choose the removal range, retry a single time, and be followed by a harness fix that stops edits to past turns.